A freelance web developer has just taken over a client's booking site. The client's feature switches live on an open source platform that he has never seen configured, and he wants to learn how the account is organized and how apps are hooked up to it.

The platform is GrowthBook, used for feature flagging and experimentation, and the GrowthBook MCP Server lets AI assistants interact with it. The server is listed in the Claude marketplace as the Growthbook plugin. Four of its tools concern this kind of structure: `get_environments` for environments, `get_projects` for projects, and `get_sdk_connections` and `create_sdk_connection` for SDK (software development kit) connections. Of these four, only the SDK connection pair includes a tool named for creating something. The freelancer adds the plugin through "Add to Claude" and works from his AI coding assistant.